The investment-proposal skill in Anthropic's anthropics/financial-services repository gives its "Proposed Investment Strategy" part four topics: the recommended asset allocation with rationale; how that allocation maps to the prospect's goals and risk tolerance; investment vehicles (ETFs, mutual funds, individual securities, alternatives); and tax-aware strategy (asset location, tax-loss harvesting). The proposed allocation goes into this table template:

```
| Asset Class | Allocation | Vehicle | Rationale |
|---|---|---|---|
| | | | |
```